Before approving a purchase, a procurement manager at an education company wants to know whether spending already committed to Anthropic can cover a new documentation tool, and whether any other invoice will arrive. The tool is Mintlify, a Claude-powered documentation platform on the Claude Marketplace.

Mintlify's listing answers through linked billing (beta). This option is open to a customer whose Claude Platform organization is billed directly by Anthropic: the customer links the organization in Mintlify, and Anthropic bills the Claude usage there. The customer can pay for that usage with an existing Anthropic commitment or pay as you go. Two limits apply. Some credits can't be used, so the manager should not assume every credit counts. Any subscription Mintlify charges is billed separately, so it belongs in her budget apart from the Claude usage.